`tool_use_id` ties a `tool_result` block to the `tool_use` block it answers in the Claude Messages API. After running a client tool, the developer appends Claude's response as an assistant message, adds a user message holding the result, and sends a second request with the same `tools`. In the Python SDK:

```python
messages += [
    {"role": "assistant", "content": response.content},
    {
        "role": "user",
        "content": [{"type": "tool_result", "tool_use_id": tool_use.id, "content": result}],
    },
]
followup = client.messages.create(
    model="claude-opus-5-6", max_tokens=1024, tools=tools, messages=messages
)
```

Claude's answer to the original question then arrives in a `text` block.